**Q: How does a triage from the is-this-a-problem skill wrap up, and who decides what happens next?**

It closes with a next-steps decision tree, and the lawyer picks. The skill, in the product-legal plugin of Anthropic's claude-for-legal repository, tells Claude to end with the tree defined in the `## Outputs` section of the plugin's CLAUDE.md. That tree has five default branches: draft the X, escalate, get more facts, watch and wait, and something else.

Those branches are "a starting point, not a lock-in." The skill instructs Claude to customize the options to what it just produced, so the defaults can be adapted to the triage at hand. In the skill's words, "The tree is the output; the lawyer picks."